A QA engineer needs a fake server so that a ticket-summary tool can be tested offline. The tool reads streamed replies from the Claude API over raw HTTP, and her mock currently sends text fragments with nothing around them.

A realistic mock should follow the order of the Server-Sent Events (SSE) that the Claude API sends for a simple text response:

```
message_start
content_block_start
content_block_delta
content_block_stop
message_delta
message_stop
```

`message_start` fires once at the beginning with message metadata. The three content block events then open a block, update it for each token or chunk, and mark it complete. `message_delta` follows with `stop_reason` and usage, and `message_stop` fires once at the end. A client that quits reading at `content_block_stop` would therefore miss the stop reason and usage, which is a bug her mock can now expose.